A QuickSwap or Uniswap V4 position can list the same token in multiple entries, for example as supply and as unclaimed rewards. For that reason the `children` of each position from TRES's `getStatelessWalletsPositions` query are summed per symbol, and amounts that arrive as strings are converted first:

```python
amt = float(c['amount']) if isinstance(c['amount'], str) else c['amount']
```

The position's `displayName` tells which protocol and tokens it involves. This handling is specified in tres-asset-balance-validation, a skill of the TRES Finance plugin for Claude Code that compares TRES balances with DeBank.